At the end of a two-hour run, a genealogy tool written in Rust asks Claude to turn hundreds of parsed parish records into one family history. Last night that final call hit a string of server errors and gave up after the third try, wasting the run.

Three tries is the default in the Anthropic Rust SDK, which is in beta: the first attempt plus two retries. `max_retries()` changes the count, and it can be chained onto a single call, so only the closing request gets extra patience:

```rust
let message = client.messages().create(params).max_retries(5).await?;
```

The same method on the client builder sets the default for every request. Passing `0` there disables retries for the whole client:

```rust
let client = ClientBuilder::from_env().max_retries(0).build()?;
```